A bioinformatics researcher wants one Claude Code plugin to read a database on his laptop and also reach his lab's Asana projects, and he is unsure whether both should connect the same way. The plugin-dev toolkit's reference on MCP (Model Context Protocol) server types points to a different type for each.

It recommends stdio, a local server run as a child process, when running local tools or custom servers, when the lowest latency is needed, when working with file systems or local databases, and when distributing the server with the plugin. It recommends SSE (Server-Sent Events) when connecting to hosted services, when OAuth authentication is needed, when using official MCP servers (Asana, GitHub), and when automatic reconnection is wanted. The laptop database fits stdio, and the official Asana server fits SSE.